**After creating a Claude Managed Agents session with a first message included, how do I confirm the agent started working?**

Look at `status` on the object that the create call returns. When `initial_events` (the events sent at creation) is non-empty, the session is created directly in `running`. With the Python SDK:

```python
session = client.beta.sessions.create(
    agent=AGENT_ID,
    environment_id=ENVIRONMENT_ID,
    initial_events=[
        {"type": "user.message", "content": [{"type": "text", "text": "Summarize the open bugs."}]},
    ],
)
print(session.status)
```

Don't use an `idle -> running` transition as your start signal. A seeded session doesn't pass through `idle` on its way to `running`, so a client waiting for that change to learn that work began will wait forever.